# Reference sheet: what `anthropic_beta_workspace` does with unset arguments

Several nested arguments of `anthropic_beta_workspace`, the beta workspace resource in the Anthropic Terraform provider, have a default that applies when they are omitted. For a workspace that already has a value, leaving the argument out changes nothing.

| Argument | Default | Left out on an existing workspace |
|---|---|---|
| `data_residency.allowed_inference_geos` | 'unrestricted' | Current value kept |
| `data_residency.default_inference_geo` | 'global' | Current value kept |
| `inference_data_privacy.human_review` | `enabled` | Current value kept |
| `inference_data_privacy.safeguards_storage` | `internal`, or `none` with zero data retention | Current value kept |
| `inference_data_privacy.transcripts_storage` | `internal` | Current value kept |

The first default, 'unrestricted', allows inference in all geos (geographic regions), and Terraform writes it explicitly as `["unrestricted"]`. Requests that omit the inference geo parameter use `default_inference_geo`, which is "global" or "us" and has to appear in `allowed_inference_geos` unless that argument is `"unrestricted"`.

With `human_review` at `enabled`, Anthropic's human review applies to the Workspace. The other `type`, "disabled", needs Anthropic's approval.

`transcripts_storage` governs copies of transcripts and cases, meaning Anthropic's safety findings about those transcripts. Under its `internal` default no copies are made. Setting it to `external` sends copies to the External Storage that `external_storage_id` names, after the attach takes effect.

`safeguards_storage` governs the data that Anthropic's safeguards systems retain. A workspace that began on the default may later be moved to `external`, but where an existing Workspace can't make that change, the provider's documentation says to create a new one with that storage.